**Itineraries and quizzes as cards instead of paragraphs**

An events coordinator keeps asking Claude to lay out trip plans and side-by-side vendor options, then reformats the long text by hand. She asks IT whether the answers can arrive already laid out.

Claude Desktop on third-party (3P) 20.10192.0 or later offers ready-made cards, such as a comparison, a quiz, an itinerary, or a list of products. They are off by default. An administrator enables them by setting `mcpAppWidgetsEnabled` to `true` in managed configuration, which lets Claude answer with cards in addition to the charts, diagrams, and question forms that it can draw.

One consequence concerns logging. If the organization exports session activity to its own OpenTelemetry collector and that collector records Claude's responses, the records leave the cards out, so an itinerary shown as a card won't appear in them.